### HCL for an agent without the built-in web tools

**Asked:** Terraform provider, Claude Managed Agents. Which resource and argument disable `web_fetch` and `web_search`? Snippet please.

**Answered:** Use the `tools` argument of an `anthropic_beta_agent` resource:

```hcl
tools = [
  {
    agent_toolset_20260401 = {
      configs = [
        { web_fetch = { enabled = false } },
        { web_search = { enabled = false } },
      ]
    }
  },
]
```

The structure differs from the API's JSON. There, the toolset is the value of `type` and each tool is the value of `name`. In Terraform both become keys: `agent_toolset_20260401` wraps the toolset's settings, and each tool name wraps its own `enabled` flag. Built-in tools you don't list, such as `bash` and `grep`, stay enabled by default. Claude Managed Agents is a beta feature.